**Q: In a five-call conversation on the Claude API, which calls get faster if I use a message thread?**

Calls two through five are the candidates. A message thread lets every call after a conversation's first send only its new messages, so the metric it moves is time to first token (TTFT) as the client sees it on those later calls.

Call one is unaffected. Two cases follow from that: a task that consists of a single call gains nothing, and neither does a wait that you measure on a task's first call. If your latency dashboard tracks only the opening response of each task, a thread can't move that number, and you would need to read TTFT on the later calls to see its effect.